"Are we mixing up customers?" asks the lead developer of a pet insurance claims helper on `claude-opus-5-6`. The Claude API has returned a 400 saying a `thinking` block "is bound to a different conversation", and she has spent the morning auditing session IDs for crossed accounts.

The wording points somewhere else. For models with preserved thinking, the API runs a prefix check on each returned thinking block, and sessions and users are not part of that comparison. "A different conversation" means that the content before the block differs from what was there when Claude produced it. One customer in one continuous chat can trigger the error if the app edits earlier content, or if it leaves out or moves a thinking block that sat between others. Her time is better spent comparing what the app sends ahead of the failing block. The error text can also name what changed.